`requires_action` is a value of `stop_reason.type` on a `session.status_idle` event in Claude Managed Agents. It signals that the session has paused for a tool call. What ends the pause depends on the kind of call. For a custom tool call, or for a request to confirm a tool call, your code is the only party that can answer, so an agent that uses either needs client code that responds.